A technical writer, Lena, was sent the test results for a Claude Code plugin that drafts changelog entries. She has no copy of the repository, so her colleague offered to paste each test's wording and pass criteria into a chat for her.

He doesn't have to. The HTML report from `claude plugin eval` (Claude Code v2.1.269 or later), `report.html`, includes that material. A case in the suite is a realistic prompt plus one or more graders, which are pass/fail checks such as a regex over the reply or a rubric that a second model judges the reply against.

Within each case, below the runs, the Prompt and Graders sections show the case's prompt and each grader's rubric or pattern. Lena can see what was asked and what counted as good from the report alone, without the suite's files.